The zoom-refinement crop command in the pdf skill's FORMS.md (anthropics/skills repository) cuts out part of a page image so a form field's position can be measured precisely:

```bash
magick <page_image> -crop <width>x<height>+<x>+<y> +repage <crop_output.png>
```

Here `<x>, <y>` is the top-left corner of the crop region, obtained by taking the rough estimate of the field's position minus padding. `<width>, <height>` is the size of the region, which is the field area plus about 50px of padding on each side. The crop is repeated for each field, with nearby fields grouped into single crops when possible.